**EKS and the Claude API: is STS the only option?**

*All my stuff is in EKS pods. I assumed I have to call STS `GetWebIdentityToken` to federate with the Claude API. True?*

No. EKS workloads that authenticate to the Claude API with Workload Identity Federation (WIF) have two choices. One is the AWS STS `GetWebIdentityToken` API, which is the recommended path and also covers Lambda, EC2, and ECS. The alternative is the Kubernetes projected-token path. It takes fewer configuration steps, but it works only inside a pod. If everything you run lives in EKS pods, the projected-token path is available to you. Code that also has to run on Lambda, EC2, or ECS can't rely on it there and should use the STS path.